# Overriding every cache lifetime control in Claude Code with five minutes

Managed settings may specify a one-hour prompt cache that you want to step around, or you may be investigating cache behavior, or measuring the short TTL (time to live) against the long one. All three cases call for a switch that no other TTL control can outrank and that applies to your main conversation and to subagents, compaction, and other outside requests alike. Claude Code provides that switch as an environment variable:

```bash
FORCE_PROMPT_CACHING_5M=1 claude
```